**Which Zoom flow fits an app that acts for one user at a time**

When an app has to act on behalf of individual Zoom users, the OAuth 2.0 flow that suits it is the Authorization Code flow, which Zoom integration material also labels User OAuth. The partner-built Zoom plugin in Anthropic's knowledge-work-plugins repository on GitHub makes this assignment in its rest-api skill, in the guide on authentication flows. The same guide recommends a different flow, Server-to-Server OAuth, for backend work that involves no user interaction.